Two editors at a sports news site both revise the agent's saved team-roster notes through an internal tool, and one keeps silently overwriting the other's changes. The developer has started sketching a lock table to stop it.

Claude Managed Agents (beta) offers a check for this. The roster is a memory, a text document in a memory store, and an update can carry an optional `precondition` holding the SHA-256 hash of the content the editor started from:

```
POST /v1/memory_stores/{memory_store_id}/memories/{memory_id}
anthropic-beta: agent-memory-2026-07-22

{
  "content": "<revised roster>",
  "precondition": {"type": "content_sha256", "content_sha256": "<hash>"}
}
```

If the hash doesn't match, the update returns `409` with `memory_precondition_failed_error`. The tool can then reread the memory and show the editor the newer text. Among memory operations, only `update` accepts `precondition`; create and delete do not.